An administrator granting a colleague access to Claude in a Google Cloud project first needs to know which offering is involved, since the two draw on different role sets. If the workload runs on Vertex AI, the relevant permissions are Google's own Vertex AI roles. If Anthropic operates the API, the project uses three IAM roles that begin with `roles/claude.`: `roles/claude.viewer`, `roles/claude.user` and `roles/claude.admin`. Seeing those names identifies Claude Models on Google Cloud (Anthropic managed).